After a week-long regional tournament, a volunteer at a youth football club is left with hundreds of pictures sent in by parents, in a jumble of file types and sizes. The committee wants them in one format, scaled down for the club website, and also gathered into a printable booklet and something to project at the awards evening.

The Contenta Converter plugin in the Claude marketplace lists each of those jobs. According to its listing, it offers batch image conversion, resizing, effects, metadata, PDF albums and slideshows for more than 100 image formats. Batch conversion and resizing answer the format and website requests, a PDF album answers the booklet, and a slideshow answers the awards evening. The volunteer needs a Windows PC, since the listing describes the plugin as running there locally on the user's files, driven from an AI agent.